**One object for listing and calling MCP tools in Python**

Finding out which tools a Model Context Protocol (MCP) server has, and then running one of them, does not take two different objects in the Python MCP SDK. A program sends its communication with the server through a single object, and each of those two actions is a method on that object. In the client tutorial, which requires SDK 2.4.0 or higher, the object is an instance of `Client`:

```python
from mcp import Client
```